**Decision guide: which `provider_config` does your CMEK key need?**

When you register a customer-managed encryption key (CMEK) on Claude Platform through the Admin API, you create an external key, a record that points to a key already made in your cloud key service. The `provider_config` argument tells Anthropic where that key is, and its shape depends on the provider. The Python examples below assume `client = anthropic.Anthropic()`.

**Your key is in AWS KMS.** Set `type` to `"aws"` and identify the key by its ARN, in `kms_arn`.

```python
client.organization.external_keys.create(
    display_name="<friendly-name>",
    geo="us",
    provider_config={"type": "aws", "kms_arn": "<key-arn>"},
)
```

**Your key is in Google Cloud KMS.** Set `type` to `"gcp"`. The `key_name` field holds the full key resource name, which starts with `projects/`.

```python
client.organization.external_keys.create(
    display_name="<friendly-name>",
    geo="us",
    provider_config={
        "type": "gcp",
        "key_name": "projects/<project-id>/locations/<region>/keyRings/<keyring-name>/cryptoKeys/<key-name>",
    },
)
```

**Your key is in Azure Key Vault.** Set `type` to `"azure"` and give three values: the vault URI, the key name, and the vault's tenant ID.

```python
client.organization.external_keys.create(
    display_name="<friendly-name>",
    geo="us",
    provider_config={
        "type": "azure",
        "vault_uri": "https://<vault-name>.vault.azure.net/",
        "key_name": "<key-name>",
        "tenant_id": "<tenant-id>",
    },
)
```

Note that `key_name` means different things for two providers. Google Cloud KMS takes the whole resource path there, while Azure Key Vault takes the key name and locates the vault through the separate `vault_uri` field.

**You have no key yet.** Create one in AWS KMS, Google Cloud KMS, or Azure Key Vault first, and keep the values that the setup steps tell you to copy. The Admin API calls start from a key that exists.

Whichever provider you pick, the create call responds with an object of this form, and its `id` goes into the later validate and attach calls:

```json
{
  "type": "external_key",
  "id": "ekey_<id>",
  "display_name": "<friendly-name>"
}
```